A Python helpdesk triage service has a home-made loop that watches a SPIRE token file and rebuilds its Claude client whenever the file changes. The file holds a JWT-SVID, the workload's signed identity token, kept fresh by the spiffe-helper sidecar.

File-based Workload Identity Federation makes the loop unnecessary. The Anthropic SDK reads the file on every token exchange, so it always picks up the most recently rotated JWT-SVID. Set `ANTHROPIC_IDENTITY_TOKEN_FILE` to the path spiffe-helper writes, such as `/var/run/secrets/anthropic.com/token`. Also set `ANTHROPIC_FEDERATION_RULE_ID`, `ANTHROPIC_ORGANIZATION_ID`, `ANTHROPIC_SERVICE_ACCOUNT_ID`, and `ANTHROPIC_WORKSPACE_ID`. The Python client then needs no arguments:

```python
import anthropic

client = anthropic.Anthropic()

message = client.messages.create(
    model="claude-opus-5-6",
    max_tokens=1024,
    messages=[{"role": "user", "content": "Hello, Claude"}],
)
```